`auto`, which needs Java SDK 2.63.0 or later, is a permission policy in Claude Managed Agents (beta) under which a tool call can pause for approval. The reply comes from your own code, specifically the event loop that streams the session's events. Two rules govern that reply. If no person is watching the run, the loop answers `deny`. In no case should the loop send `allow` for every call that pauses.

```java
BetaManagedAgentsAgentToolsetDefaultConfigParams.builder()
    .permissionPolicy(BetaManagedAgentsAutoPolicy.builder().build())
    .build()
```